**How low can I set effort on Sonnet 5.5 before accuracy becomes a problem?**

It depends on your tasks, but the Claude latency optimization cookbook (November 2, 2026) gives one data point. Its eval had a 95% accuracy bar, and each effort level ran in four loop variants: no change, prefetch (saving the agent's first lookup), bigger pages, and both together.

Sonnet 5.5 at low effort missed the bar in all four, scoring 93.8–94.9%. At high effort it passed in all four, with 97.5–98.1%. Medium effort sat on the boundary: it cleared the bar with prefetch alone (97.1%) or bigger pages alone (95.9%), but missed with no loop change (94.8%) and with both changes combined (94.7%).